**Q: How do I get the Claude API to throw out old tool results automatically? Python SDK.**

Turn on tool use clearing, one of the context editing options. It is a beta feature, so call `client.beta.messages.create` and pass the beta name along with a `context_management` edit:

```python
import anthropic

client = anthropic.Anthropic()
response = client.beta.messages.create(
    model=MODEL,  # your model ID
    max_tokens=2048,
    tools=TOOLS,
    messages=messages,
    betas=["context-management-2025-06-27"],
    context_management={
        "edits": [
            {
                "type": "clear_tool_uses_20250919",
                "trigger": {"type": "input_tokens", "value": 150_000},
                "keep": {"type": "tool_uses", "value": 1},
            },
        ]
    },
)
```

Here the trigger is 150,000 input tokens and one tool use is kept. Once the conversation crosses the trigger, the API replaces older tool results with a short placeholder before the request reaches the model. Every clear invalidates the prompt cache from the edited point forward, so set the trigger high enough that clears stay infrequent.